**From a Slack ID to a readable Claude Tag channel**

An admin who knows a channel only by Slack's own identifier can't read its Claude Tag settings yet. The first step is a lookup by Slack ID, and organizations on a Slack Enterprise Grid should try the Grid's ID too. If the lookup comes back empty, the fallback is reading the workspace with inherited values included. If it succeeds, it yields what a channel read requires in the beta Claude Tag API for Claude Enterprise organizations: the channel's `slch_` ID.